**Q: Live sharing of a connector on our Claude artifact stopped, yet the feed shows no revocation. Shouldn't there always be one?**

No. In the Compliance API feed (`GET /v1/compliance/activities`), `claude_artifact_connector_share_revoked` records a revoked connector (MCP server) share, after which the artifact stops running that connector's calls with the member's access. The actor is whoever revoked it, or the system when the sharing member was found to have view access only.

A share can also stop, temporarily or permanently, without that record, for example when:

- the artifact is deleted (see `claude_published_artifact_deleted`);
- the member removes the connector, or their account is removed;
- the member has not opened the artifact for a long time;
- the member no longer has direct access to it;
- an administrator turns Live sharing off.